Diego writes internal guides for a marketing agency. A colleague wants to research software and post product announcements from Claude, and Diego needs an exact inventory of what the add-on offers before he documents it.

The add-on is the Product Hunt plugin, and its Claude marketplace listing shows 18 tools, the named operations that the plugin provides:

```
find_alternatives
find_investable_startups
get_categories
get_launch
get_launch_context
get_leaderboard
get_my_account
get_product_profile
get_products
list_my_launches
open_launch_editor
prepare_launch_asset
search_launches
semantic_product_search
start_launch
submit_feedback
submit_launch
update_launch
```

The listing gives these names alphabetically, from find_alternatives to update_launch. Diego can copy them into his guide next to the listing's description of the plugin, which covers researching software through more than a decade of Product Hunt launch history and creating and managing launches and hunts. The page is claude.com/marketplace/plugins/product-hunt.